`io.modelcontextprotocol/subscriptionId` is a field inside `_meta` that ties a notification to the `subscriptions/listen` request it was delivered for. In the Model Context Protocol (MCP) stdio transport, specification version 2026-07-28, clients MUST use this field to correlate notifications that arrive for an active `subscriptions/listen` request. Those notifications come in on the server's `stdout`, the same channel that carries every other server message.